`accessTokenAcceptedVersion` is a setting in an Entra app's Manifest. For a customer's own app serving the Claude Office add-in, it must be set only if the admin configured Expose an API:

```json
"accessTokenAcceptedVersion": 2
```

When it is left unset, Entra issues v1.0 access tokens, whose `iss` (issuer) claim lacks `/v2.0` and which carry no `preferred_username`. The claude-for-msft-365-install plugin warns that most JWT middleware rejects such tokens by default.